**Briefing: Releases and Updates for Zoom Video SDK Apps on macOS**

*Subject.* This briefing covers what the Video SDK macOS preflight runbook, part of the partner-built Zoom plugin for Claude in Anthropic's knowledge-work-plugins repository, says about versions, cleanup and post-update faults.

*Status of the document.* The runbook is a recommended operational convention and is not a required skill file. The skill's entrypoint is `SKILL.md`.

*Before release.* Names in the SDK and API can drift from one version to another, the runbook warns. Current names should therefore be validated against the docs or the raw docs ahead of release. The raw-doc locations it lists are `tools/zoom-crawler/raw-docs/developers.zoom.us/docs/video-sdk/macos/` and `tools/zoom-crawler/raw-docs/marketplacefront.zoom.us/sdk/video-sdk/macos/`.

*Before a deployment update.* SDK version compatibility is to be re-checked. The runbook places this item in the same check as cleanup, which consists of leaving or ending the session, releasing helper and client resources, and removing listeners so that a rejoin does not produce duplicate callbacks.

*After an update.* When behavior turns inconsistent following an update, the runbook's decision tree attributes it to the wrapper and the native SDK being on mismatched versions. Stuck media state sits on a different branch of the tree and has different suspects: an issue with listener binding or order, or a problem with a permission or a device. A team that sees trouble after shipping should identify which of these two symptoms it has, since one leads to a version comparison and the other to listeners, permissions and devices.